**Comparing models when size limits are equal**

A podcast studio's developer is choosing Claude models for show notes, script editing and bulk transcript tagging. She begins by asking which model accepts the longest transcript, but that question does not separate them. Claude Fable 5.2, Claude Opus 5.6 and Claude Haiku 5.5 all have a 1M-token context window and 128K max output on the synchronous Messages API.

| Model | Input / output per million tokens | Thinking | Default effort | Reliable knowledge cutoff |
| :-- | :-- | :-- | :-- | :-- |
| Claude Fable 5.2 | $8 / $40 | Adaptive (always on) | `high` | Jun 2026 |
| Claude Opus 5.6 | $4 / $20 | Adaptive (always on) | `medium` | Oct 2026 |
| Claude Haiku 5.5 | From $0.10 / $0.50 | Adaptive | `medium` | Jun 2026 |

Adaptive thinking lets the model decide how much to think, steered by the `effort` parameter, whose Claude API default is shown. Haiku 5.5 has the lowest starting price, and Opus 5.6 has the latest cutoff of the three.